A `policy_denied` failure in an NVIDIA OpenShell sandbox does not have to be the end of a request. If the user's task still depends on the request that was denied, the agent is told not to accept the denial as final and to move on to submitting a policy proposal for approval. This guidance comes from the skill named `openshell-policy-advisor`, a copy of which is kept in anthropics/claude-quickstarts.